At startup, Claude Code connects at most 3 local stdio MCP servers at a time and at most 20 remote HTTP/SSE servers at a time, unless you change those defaults. Each kind of server has its own environment variable. Remote parallelism is set with `MCP_REMOTE_SERVER_CONNECTION_BATCH_SIZE`, while the local limit comes from `MCP_SERVER_CONNECTION_BATCH_SIZE`, the name without `REMOTE` in it.